**One logical change per pull request, and a checklist first**

One logical change per pull request, with commits that follow Conventional Commits, is the version-control rule that a sample skill sets for a Claude Managed Agents coding agent. Before a pull request is opened, the agent is also pointed to a separate file by this closing instruction:

```markdown
See CHECKLIST.md before opening a pull request.
```

Both directions are part of `backend-conventions`, a skill that holds house rules for a backend monorepo. Its `SKILL.md` is in the `coding-agent` example of anthropics/terraform-provider-anthropic on GitHub.